**Q: Where does `/legal-clinic:draft` get the clinic's settings and the client's facts?**

They come from two different places. The draft skill in Anthropic's legal-clinic plugin, published in the claude-for-legal repository, tells Claude to load the clinic's configuration file:

```
~/.claude/plugins/config/claude-for-legal/legal-clinic/CLAUDE.md
```

That file supplies the clinic's practice areas, its practice-area templates, its supervision style and its jurisdiction, meaning the state, the local court and any local rules that were ingested. The facts of the particular matter come from elsewhere: Claude is told to take them from the case notes or the intake summary.